**Q: A colleague told me Claude's Admin API handles the same set of things whichever kind of organization you have. True?**

Only partly. Members are the overlap: the Admin API manages them in a Claude Console organization and in a Claude Enterprise organization. The other objects depend on the organization type.

| Organization | What the Admin API manages |
|---|---|
| Claude Console (for building with the Claude API) | Members, workspaces, Developer API keys |
| Claude Enterprise (for using Claude apps such as claude.ai) | Members, groups |

Workspaces and Developer API keys are therefore Claude Console work, while groups, which connect members to custom roles, are Claude Enterprise work. The Claude Enterprise side goes by the name User management.